A finance controller planning next year's spend needs to know whether a supplier's contract rolls over by itself and how much notice is needed to stop it. The vendor-check skill of Anthropic's Legal Productivity Plugin, found in anthropics/knowledge-work-plugins, reports a fixed set of fields for every agreement it finds. These are the agreement type (NDA, MSA, SOW, DPA, SLA, License Agreement, etc.), the status (Active, Expired, In Negotiation or Pending Signature), the effective date and the expiration date. Auto-renewal is given as yes or no, with the renewal term and notice period, which answers the controller's question. The remaining fields are key terms (liability cap, governing law, termination provisions) and any amendments or addenda on file.